**Self-hosted sandboxes: status, header, and platforms**

Self-hosted sandboxes, the Claude Managed Agents feature that runs an agent's tool calls on your own infrastructure, are in beta and use the beta header `managed-agents-2026-04-01`. Three platforms offer them, each in beta: the Claude API, Claude Platform on AWS, and Claude Models on Google Cloud (Anthropic managed). Google Cloud comes with one extra condition. There you write the worker yourself (the worker is the process that executes tool calls), and it calls the Environments Work endpoints.